A backend lead maintains a Claude Code plugin that already contains a review agent, a documentation skill and a few hooks. Her teammates want one short thing to type that puts those parts to work, and she wonders whether a typed shortcut can reach them at all.

It can. The command-development skill of the plugin-dev plugin, kept in the GitHub repository anthropics/claude-plugins-official, teaches that slash commands can integrate with other plugin components to build powerful workflows. A slash command is a Markdown file holding a prompt that Claude executes when the command is invoked. The skill covers three kinds of component. A command can launch a plugin agent for a complex task, draw on a plugin skill for specialized knowledge, or coordinate with hooks, which execute automatically on tool events. It also shows a multi-component pattern that combines agents, skills and scripts in a single command.